Every Claude API call that a product makes for its users has to be paid for by someone, and ordinarily that is the developer. Where the users are businesses that already hold a Claude organization and already pay Anthropic, the charge can go to them instead. The Claude Platform feature that does this is called Linked billing. It is a beta feature, and it fits best when such Claude Platform customers make up most of the product's user base.